**Q: Two jobs on Claude Haiku 4.5: a fast classifier with no thinking, and an analyzer with a thinking budget. How does each one map to Claude Sonnet 5.6?**

Both end up controlled by effort. Thinking is always on in Claude Sonnet 5.6, so the classifier moves to adaptive thinking at `low` effort, and you raise its output limit (`max_tokens`). That step applies to code from any starting model that ran without thinking. In the Messages API request body, the effort setting looks like this:

```json
{
  "model": "claude-sonnet-5-6",
  "output_config": { "effort": "low" }
}
```

The analyzer drops its thinking budget and sets an effort level instead. That swap applies to code coming from Claude Sonnet 4.6, Claude Sonnet 4.5, Claude Sonnet 4, or Claude Haiku 4.5. The default level is `medium`, which is the suggested starting point for code that already used thinking.